**What do Twitter and Microsoft set through Anthropic's websites, on which domains, and for how long?**

Twitter has six targeted-marketing cookies. On .twitter.com, `guest_id`, `guest_id_ads`, `guest_id_marketing` and `personalization_id` each last 348 days. On .t.co, `muc` and `muc_ads` each last 400 days. Microsoft has four, also for targeted marketing. Three are used on claude.ai and claude.com: `_uetsid` for 1 day, `_uetvid` for 390 days and `_uetmsclkid` for 90 days. The fourth, `MUID`, is on bing.com and lasts 390 days. Anthropic classes all ten as Marketing cookies, which are not necessary to deliver its Services.